Writing absolute paths in the samplesheet, and running `ls /path/to/file` to confirm that each file exists, are the steps to take when an nf-core pipeline stops with a "No such file" error. This pair of fixes is given among the pipeline failures covered by the troubleshooting reference of the nextflow-development skill, one of the skills in the bio-research plugin in Anthropic's knowledge-work-plugins repository.